**The limitation zone of Next Token Prediction**

The limitation zone covers two kinds of work. The first is novel or sparse territory. The second is any task that requires telling what is "true" apart from what merely "sounds true." The term comes from Claude Academy's AI Capabilities and Limitations course, where it marks the limits of Next Token Prediction, the process through which generative AI writes answers word by word based on what tends to follow what.